The Ralph Loop plugin's `/ralph-loop` command includes instructions addressed to Claude, beginning with "Please work on the task." It then explains the mechanism: "When you try to exit, the Ralph loop will feed the SAME PROMPT back to you for the next iteration." According to the command, Claude will see its previous work in files and in git history on each new pass, and that record is what allows it to iterate and improve within the Claude Code session.